**What goes in `external_key_id`?**

*Python SDK. Workspace update has `external_key_id`. What value, and what does it do?*

Pass the ID of a CMEK external key, the value that begins with `ekey_`. CMEK stands for customer-managed encryption key, and Anthropic's Admin API represents such a key as an external key at `/v1/organizations/external_keys`. Supplying that ID in a workspace update is how you attach the key to the workspace:

```python
client.beta.organization.workspaces.update("<workspace-id>", external_key_id="ekey_...")
```

The workspace ID is the first, positional argument, and the key ID goes in as a keyword. The call belongs to `client.beta.organization.workspaces`, while the key's own operations, `create` and `validate`, belong to `client.beta.organization.external_keys`. Both accessors are available in SDK releases from August 26, 2026 on.